Adobe for Claude is an Adobe plugin in the Claude marketplace, and one of its key capabilities is to create, review, and refine PDFs. It turns designs into shareable PDFs, organizes pages, and edits content. The plugin also redacts sensitive information and adds annotations, and it lets users review documents in an interactive viewer.